**Worked example: a payables request in the Small Business plugin**

Suppose an owner using Anthropic's Small Business plugin with QuickBooks asks, "Who do we owe the most, what's due this week, and can you enter this new bill?" The plugin's QuickBooks report traps file settles each part.

*Who is owed the most.* The tempting tool is `qbo_accounting_get_ap_aging_summary`, but it subtracts credit memos, overpayments and returns inside its aging buckets, and a large credit can push a bucket and the overdue total negative. Trap 6 rules the summary out as a source for anything, rankings included, because each vendor's total is already netted. In the file's illustration, a vendor with USD 2.4M overdue and a USD 1.5M credit ranks at USD 911k. The skill reads `qbo_accounting_get_ap_aging_detail` and totals the rows itself, with bills arranged by due date and credits kept apart and reported as credits.

*What is due this week.* The skill narrows the detail call with `due_before`, which sets a date window. If the owner follows up about one supplier, `vendor_name` limits the call to that vendor. A request for total payables across the whole book is answered from the balance sheet's A/P (accounts payable) line.

*Entering the bill.* The skill does not offer to do this in QuickBooks. The file says the connector writes only on the sales side, covering invoices, estimates, customers, products, payment links, recurring invoices and payroll, and has no tool to create a bill, a vendor or an expense. The skill can read purchases and stage the bill elsewhere.